**Domain lists on `web_fetch_20250910`**

`allowed_domains` and `blocked_domains` are two optional fields on the web fetch tool `web_fetch_20250910` in the Claude API beta Messages endpoint. Each takes an array of strings or null. `allowed_domains` is the list of domains to allow fetching from, while `blocked_domains` is the list of domains to block fetching from.

```json
{
  "type": "web_fetch_20250910",
  "name": "web_fetch",
  "allowed_domains": ["example.com"]
}
```